**My understanding is that the Brightflag plugin lets me work with our Brightflag data without leaving Claude. Have I got that right, and which data does it cover?**

Yes, that is its stated purpose. The plugin, listed in the Claude marketplace, connects Claude to Brightflag, an Enterprise Legal Management platform for corporate legal teams and outside counsel. According to the listing, connecting lets you "interact with matter, vendor and spend data within Claude." Those three kinds of data show up in the plugin's tool names, for example `search_matters` for matters, `list_vendors` for vendors and `get_spend_overview` for spend.